Élodie is testing a translation service and asks Claude Code to send it a French sentence full of accented letters. Her shell is Git Bash, and the request goes out through `curl`, the command-line tool for making web requests. Claude Code shows a warning:

```
curl in Git Bash can garble the non-ASCII characters
```

Non-ASCII characters are those outside the basic ASCII set, such as é or ç. The warning is specific to `curl` in Git Bash, where these characters can be garbled. The fix is to ask Claude to pipe the non-ASCII text into `curl` with `echo`. Élodie writes, "Pipe the French sentence into `curl` with `echo`," so that the text reaches `curl` through the pipe.